**Briefing: the Candid plugin for Claude**

Candid appears in the Claude marketplace as a plugin, at claude.com/marketplace/plugins/candid. Its one-line description reads "Research nonprofits and funders using Candid's data," and that line marks out its subject: the organizations that do nonprofit work and the funders that give them money.

The listing presents the plugin as a way to bring Candid's nonprofit and funder data, which it calls comprehensive, directly into Claude. Three kinds of use follow from that, by the listing's own account. A user can search millions of organizations. A user can discover funding opportunities. A user can also reach expert knowledge and news about the social sector. All three, the listing says, happen through natural conversation, meaning that the user asks Claude in ordinary language.

Behind that conversation sit six tools, the named functions that the plugin adds to Claude:

1. `knowledge_resources`
2. `identify_mentioned_organizations`
3. `search_organizations`
4. `taxonomy_terms`
5. `identify_locations`
6. `current_date`

Two of the six names contain the word "organizations" (`search_organizations` and `identify_mentioned_organizations`), and two begin with "identify" (`identify_mentioned_organizations` and `identify_locations`). The remaining three are `knowledge_resources`, `taxonomy_terms` and `current_date`. The marketplace page carries an "Add to Claude" link, which opens in a new tab.